Suppose ten Core Maintainers are eligible to vote on an MCP (Model Context Protocol) proposal, and five vote yes while the others abstain or are absent. The proposal is not accepted, because five is not more than half of ten, even if those five were most of the meeting's attendees. It is not rejected either, since rejection takes a majority voting against; it goes back for revision or later review. These outcomes follow from the SEP acceptance rule in SEP-3398, accepted on 2026-10-14.